**Q: For a Python MCP server with many tools, what does Anthropic's mcp-builder skill expect me to factor out into shared code?**

The skill's Python guide, in the anthropics/skills repository, states that an implementation "MUST prioritize composability and code reuse." It names five things to extract as common functionality:

- Reusable helper functions for operations used across multiple tools.
- Shared API clients for HTTP requests, in place of duplicated code.
- Error handling logic, centralized in utility functions.
- Business logic, moved into dedicated functions that can be composed.
- Shared markdown or JSON field selection and formatting.

The guide's complete example follows this with two shared utilities. `_make_api_request` is described as a reusable function for all API calls, and `_handle_api_error` provides consistent error formatting across all tools.